**What triggers a deferred web fetch?**

*Terse one: Claude API, `web_fetch` call in the response, no result. What do I call to execute it?*

Nothing special. Your next Messages request is the trigger: the API runs the pending server tool at the start of that request. This holds in both situations that leave a server call unrun:

- After a `pause_turn` response, where you re-send the assistant content as-is, or use the resumption token if the request enables Resumable Messages (beta).
- After a response that mixed a server tool with one of your client tools and stopped with `tool_use`, where you add a user message of `tool_result` blocks.

Include the same tools in either follow-up. If the waiting tool is no longer defined, the API rejects the request.